**Q: Isn't the Spring AI MCP client limited to one local stdio server? That's all the Brave chatbot example shows.**

That limit does not exist. The Java example defines a single stdio server, but Spring AI's Model Context Protocol (MCP) client supports multiple clients and multiple transport types. The transports are `STDIO` and Streamable HTTP, and Streamable HTTP is the one for connecting to a remote MCP server.

The client also integrates with Spring AI's tool execution framework, and it handles client initialization and lifecycle management automatically. With `spring-ai-starter-mcp-client` active, one or more `McpClient`s are created from the server configuration that you provide.